An upgrade request opens the link, a persistent two-way channel stays up, JSON-RPC messages travel over it, keep-alive messages act as a heartbeat, and a dropped link reconnects automatically. Those five stages, named handshake, connection, messages, heartbeat and reconnection, make up the lifecycle of the WebSocket server type that Claude Code plugins can use for the Model Context Protocol (MCP). The plugin-dev toolkit's MCP server types reference lists them in that order.